**Q: I'm new to testing prompts for Claude. People keep saying "run an eval." What does that process actually involve?**

A prompt evaluation, or eval, measures how well a prompt performs so that you can improve it. The Claude Academy course "Claude with Google Cloud's Vertex AI" teaches a typical workflow with five steps:

1. Draft a prompt, which becomes your baseline.
2. Create an evaluation dataset of sample inputs for that prompt.
3. Merge each input with the prompt, feed the complete prompts through Claude and collect the responses.
4. Feed the responses through a grader, which scores their quality.
5. Change the prompt and repeat the process.

Averaging the grader's scores gives one number per prompt version, and you compare those numbers to see which version performs better.